**Our script was adjusting organization membership through the Claude API when one call failed with a 409 and the code `concurrent_membership_change`. Did we send something malformed, or what's going on there?**

The code points to timing. In the Claude API's Organization endpoints, `concurrent_membership_change` (HTTP status 409) means that another change to the organization's members is in progress. The instruction for this error is to retry the request once that other change completes. Your script can recognize the case by the `error_code` value `"concurrent_membership_change"`, which also appears in the error's `ConcurrentMembershipChangeErrorDetails` object.